Pull requests sent to a code review bot vary from a one-line fix to a sweeping refactor. To keep the review from overflowing, the developer estimates the diff's size from its character count and shrinks `max_tokens` to match, which often leaves reviews needlessly brief.

The Claude Messages API makes that guess unnecessary. The bot can request the maximum possible tokens without knowing the exact input size, then read `stop_reason`. If Claude hits the model's context window limit before `max_tokens`, it stops and the response has `stop_reason: "model_context_window_exceeded"`. The review is still valid, but it was limited by the context window, so the bot treats it as truncated and appends a notice for the reader.

Claude 4.5 and later models can return this value. Earlier models need the beta header `model-context-window-exceeded-2025-08-26`. Requests that enable Resumable Messages (beta) follow that feature's own steps instead.